`check-unpaid-invoices` is a skill in MakeBox's Invoices & Payments for GoHighLevel plugin for Claude. It shows who owes money in GoHighLevel by listing unpaid and overdue invoices, organized by customer and by how late they are, with totals. Its description says to use it when someone asks who owes them, who has not paid, or which invoices are overdue.